**Q: I like to verify claims myself. Where does Claude Security's early reachability audit keep the evidence?**

In two places. The early reachability audit, stage 2 of the attack-surface-analysis skill in the Claude Security plugin for Claude Code, keeps each finding's record under `findings/` and every other item's trace in `inventory.md`. A trace is the recorded code path from an entry point to the item, and storing them this way lets every claim be checked against its trace. Both are written in the layout that the skill's SKILL.md gives. The stage's report is delivered as the final message of the run, and the skill requires that report to stand alone.